**Questions and answers: what changes on a Plugin object, and when**

These answers concern the Plugin object of the Plugins API, returned for example by `POST /v1/organizations/plugins`. The API is limited to Claude Enterprise organizations and excludes Claude Platform (Claude Console) organizations and those with HIPAA readiness enabled. The "served version" is the one claude.ai serves to members.

*A new version has a new description. Why does the object show the old one?*
The fields `description`, `display_name` and `manifest_version` follow the served version, and each is nullable. `manifest_version` carries that version's manifest `version` after normalization for display.

*Does a new version go live by itself?*
Normally it does so on being stored, provided `served_version_pinned` is false. The flag is true once the served version has been pinned, whether in claude.ai or through Update Plugin.

*Which events move `updated_at`?*
Any change of served version moves this RFC 3339 timestamp, and pinning an unpinned Plugin to its current version counts as one. A new version normally moves it too. For a version saved in claude.ai that is held for its content scan, the move comes when it becomes the served version and not necessarily at storage. Edits to installation settings or shares leave it alone.

*A second scan is running, so why is `content_scan.status` still `completed`?*
After any scan of the version has completed, `content_scan` reports the newest completed one while later scans run. It shows `errored` instead for as long as the outcome cannot be read.

*Why is the creator's email missing?*
A `user_actor` in `created_by` has a `user_id`, but `email_address` may be null, for example when the person is no longer a member. An `api_actor` stands for an Admin API key and carries `api_key_id`, matching the Compliance API activity feed's form. `created_by` itself is null when no creator is recorded.